Customer growth of 200% in three months followed one company's integration of Claude, according to an Anthropic customer case study. The explanation the case study gives is financial: moving to Claude Sonnet brought an 80% cost reduction, which in turn fueled rapid growth. The company in question is Pulpit AI, a tool that pastors use to turn a sermon into multiple pieces of content.